**Q: Quick one: if my Claude support agent is permitted to share a piece of personal data, should it go ahead and include it in replies?**

Permission alone doesn't meet the bar. The recommended guardrail for a Claude customer support chatbot is to strip any personally identifiable information (PII) from responses unless it is explicitly required and authorized. Both conditions have to hold:

- Authorized but not explicitly required: strip it.
- Required but not authorized: strip it.
- Explicitly required and authorized: the exception applies, and the PII can stay.

Removal is therefore the default. It belongs with the chatbot's other output guardrails, such as cross-checking responses against company policies and avoiding unauthorized promises.